# Splitting a Claude Opus 4.8 upgrade into work tickets

A team whose Messages API service runs on `claude-opus-4-8` can plan its move to Claude Fable 5.2 as four tickets, worked in order.

**Ticket 1: Data retention.** Claude Opus 4.8, like Claude Opus 5, can be used under a legacy zero data retention (Legacy ZDR) arrangement. Claude Fable 5.2 requires 30-day retention unless Anthropic expressly authorizes otherwise. If the organization is on Legacy ZDR, someone enables 30-day retention for the workspace, or confirms eligibility with the Anthropic account team, before any other ticket starts.

**Ticket 2: Changes specific to Claude Opus 4.8.** These come before the general steps. One example: Claude Opus 4.8 leaves thinking off unless asked, while Claude Fable 5.2 runs adaptive thinking even when a request has no `thinking` field. Services on an older Claude Opus model have extra steps here.

**Ticket 3: Every step of the Claude Opus 5 migration.** Work through all of them with this substitution, and follow the Claude Opus 4.8 guidance wherever the two conflict:

```python
model = "claude-opus-4-8"  # Before
model = "claude-fable-5-2"  # After
```

The steps transfer because both Opus models accept `thinking: {type: "disabled"}`, forced tool choice and the `computer_20251124` tool. Claude Fable 5.2 rejects the first two with a 400 error, and rejects the third everywhere except Amazon Bedrock. Where thinking was disabled, delete the setting, limit token spend with a lower effort level, reconsider `max_tokens` and select content blocks by `type`.

**Ticket 4: Record the old prices.** Claude Opus 4.8 and Claude Opus 5 charge identically, at $5 USD per million input tokens, $25 USD per million output tokens and $0.50 USD per million tokens of prompt cache reads. Those figures are the "before" column of the cost comparison.